An AI approaches the same problem differently depending on how the goal is framed. For that reason a request works better when it spells out both what you are trying to achieve and what you want the AI to do, which makes it more likely that the help matches what you wanted. In Claude Academy's AI Fluency for Scientists (beta), this is taught in the lesson "Set a clear goal for you and for the AI."